SDK middleware is a feature of the Anthropic SDK for intercepting and modifying the SDK's requests and responses. Its other name is interceptor. Code registered as middleware runs at two moments: before the HTTP client sends a request, and after the HTTP client receives the response. The feature is meant for cross-cutting concerns, meaning jobs that apply to many API calls at once. Typical examples are logging, custom retries, request annotation, and the use of a fallback model for requests that Claude declines.